`ANTHROPIC_API_KEY` is the environment variable that configures the LLM integration in the Zoom plugin's "AI-Powered Team Chat Bot with LLM Integration" use case, found in the anthropics/knowledge-work-plugins GitHub repository. An inline comment names `OPENAI_API_KEY` as the alternative, in keeping with a bot described as using Claude/GPT for natural language understanding. The same environment listing sets the server to `PORT=4000`.

```bash
# LLM Integration
ANTHROPIC_API_KEY=    # or OPENAI_API_KEY

# Server
PORT=4000
```